# Design Note: Why SEP-2567 Leaves MCP Handles Undeclared

**Context.** SEP-2567 (created 2026-03-11, status Final) removes sessions from the Model Context Protocol (MCP). Cross-call state is expressed with explicit state handles: a tool such as `create_basket()` returns a `basket_id`, and later calls such as `add_item(basket_id, ...)` pass it back.

**Decision.** The protocol gains no notion of a handle. There is no schema or wire format for one, and `basket_id` travels as a plain string like any other argument. Handles are a tool-design pattern, and the omission is deliberate.

**Rationale.** The proposal was limited to the minimum required to remove sessions. A mechanism for declaring handles goes beyond that minimum, so it was placed out of scope.

**Deferred options.** A follow-up proposal could make the relationship between tools explicit. SEP-2567 sketches two example approaches, and neither is part of it:

- Shared JSON Schema `$defs` could be referenced across a server's tool input and output schemas.
- A tool annotation could mark a result field as a handle.

**What a declaration would provide.** The benefit named in the proposal goes to orchestrators, the systems that coordinate agents. With declared handles, an orchestrator could tell which values are live state without parsing tool descriptions. The proposal lists three purposes for that knowledge: compaction, hand-off and cleanup.

**Status.** SEP-2567 is preserved as a record of the accepted design and does not reflect later protocol changes. Whether a declaration mechanism has since been adopted is determined by the current MCP specification and its changelog.